Comparing Anthropic's short and long triage results on Claude Sonnet 5 requires knowing that the trigger points were not the same. On the 20-issue job, a prompt above 20,000 tokens led to at least 2,000 tokens being cleared; on the long job the matching numbers were 50,000 and 40,000. In both cases the last three tool uses stayed in place. Those were the context editing settings. A separate trigger, at 50,000 input tokens for the shorter job and 80,000 for the longer, belonged to compaction.